`tool_use_id` links each `tool_result` block to the `tool_use` block it answers in Claude computer use (`computer_toolset_20260801`). The application produces exactly one result for every call in the response and places all of the results in the next `user` message. The result below answers the call whose `id` was `toolu_01HqCF3nJ4Vzr8sTkPZ2wxYA`.

```json
{
  "type": "tool_result",
  "tool_use_id": "toolu_01HqCF3nJ4Vzr8sTkPZ2wxYA",
  "toolset_name": "computer",
  "content": [{ "type": "text", "text": "OK" }]
}
```